**Proxy passwords that remain visible to Claude Code subprocesses**

A username and password embedded in an `HTTPS_PROXY` or `HTTP_PROXY` URL still reach the Bash commands and hooks that Claude Code starts, even with credential removal switched on. For sandboxed commands, the sandbox may supply those proxy variables on its own. Anything stored in `GIT_CONFIG_VALUE_<n>`, `GIT_CONFIG_KEY_<n>`, or `GIT_CONFIG_COUNT` is likewise passed along whatever it holds. These are exemptions in the subprocess environment scrub, the feature enabled by setting `CLAUDE_CODE_SUBPROCESS_ENV_SCRUB` to `1`.